Nobody needs to re-explain the on-call job to Claude every time an alert fires. One new message in the on-call channel, describing the job and supplying the runbook, is enough: Claude Tag stores it for the channel and applies it to every later paging alert that tags @Claude. Claude Tag calls this kind of one-time, lasting assignment a standing responsibility.